**After a rejected EFS attach request, is my workspace left half-updated? I sent storage and review settings together.**

Start with `error.details.error_code` in the Admin API response. A request that fails with one of the documented attach codes changes nothing, with one exception: if the error's `message` lists changes that were saved, those went through. Read the `message` before you retry.

Those codes are `human_review_on_with_external_storage`, `approval_required`, `baa_confirmation_required`, `workspace_policy_violation`, `transcripts_storage_required`, `storage_not_attachable`, and `storage_profile_mismatch`. As an example, `storage_not_attachable` can mean that the bucket isn't activated or that `external_storage_id` doesn't name External Storage in your organization.

This covers the workspace update that attaches a customer-owned bucket for Sealed Safety Data in Enterprise Frontier Safeguards (EFS, beta).